**The v1 migration guide for the Anthropic SDK for Python**

`MIGRATION.md` is the v1 migration guide for the Anthropic SDK for Python, the `anthropic` package that provides access to the Claude API. It is kept in the anthropics/anthropic-sdk-python repository. The guide is meant for developers who are upgrading from a `0.x` release of the SDK, meaning any version whose number begins with zero.